The Anthropic Go SDK supports Amazon Bedrock through the package `github.com/anthropics/anthropic-sdk-go/bedrock`, which Go code uses to call Claude on the `bedrock-runtime` endpoint. Anthropic's example that lists the available Bedrock models has one more dependency, AWS's own Bedrock client for Go. The first command installs Anthropic's package and the second installs the AWS client.

```bash
go get github.com/anthropics/anthropic-sdk-go/bedrock
go get github.com/aws/aws-sdk-go-v2/service/bedrock
```